Claude Mythos models (Claude Mythos 5.2, Claude Mythos 5.1 and Claude Mythos 5) have no listing for mid-conversation system messages on two platforms. One is Claude Platform on AWS, where Mythos is absent under the Messages API and under Managed Agents alike. The other is Microsoft Foundry (hosted on Azure), whose Messages API list holds only Opus, Sonnet and Haiku models. Mid-conversation system messages are system instructions added partway through a conversation instead of in the top-level `system` field.